Running Claude Code in a terminal, opening Claude Code in Claude Desktop's Code tab, and using Cowork in Claude Desktop all produce local sessions rather than cloud sessions. When Anthropic's HIPAA configuration names Claude Code or Cowork with the suffix "(local mode)", these three places are what it means. Working through the VS Code or JetBrains extension for Claude Code does not count as (local mode).